A construction firm rewrote its code of conduct in June. The behavior that its staff attorney is now examining allegedly took place in February, and she has both editions of the handbook on her desk.

The edition in force in February is the one that belongs in the memo. The Relevant Policies section of the memo template in the internal-investigation skill, part of the employment-legal plugin in Anthropic's claude-for-legal repository, covers policies that were in effect at the time of the alleged conduct and that bear on the issues investigated. Each policy is cited with its version. The template is explicit about later rules: "Do not cite policies that were adopted after the conduct." The June rewrite therefore stays out, as does any February policy that has no bearing on the allegations.